**A chat that had a cost code last week now comes back with `"tags": {}`. Did someone clear it?**

Not necessarily. In the Compliance API for Claude Enterprise, `tags` is never `null`, and `{}` covers several situations. The chat may have no tags, but you also get `{}` in cases such as these:

- The chat is in a project.
- The chat was deleted, so `deleted_at` is set.
- The chat's organization isn't eligible for tags.

Look at whether the chat moved into a project. While it is there, `tags` is empty, and it never shows the project's tags in place of the chat's. If the chat later moves out of the project, List chats and Get chat messages return the chat's own tags again.